**Q: Headers for creating a federation issuer on the Claude API?**

The example Create Federation Issuer request (`POST /v1/organizations/federation_issuers`) sends three:

```bash
-H 'Content-Type: application/json' \
-H 'anthropic-version: 2026-10-21' \
-H "Authorization: Bearer $ANTHROPIC_API_KEY"
```

Authentication goes in the `Authorization: Bearer` header. Despite the variable name, the bearer value has to be an OAuth access token with the `org:admin` scope, obtained from `ant auth login --scope org:admin` or a workload identity federation rule. Admin API keys are not accepted on this endpoint. `Content-Type: application/json` accompanies the JSON body, and `anthropic-version`, an optional header here, is set to `2026-10-21` in the example.